When a memory file has conflicting versions in a sandbox container and on the server, the server's copy wins, with a warning. Files changed on just one side move in the matching direction: local-only edits go up, remote-only edits come down. Each decision is made for an individual file rather than for the whole memory store. These are the per-file reconcile rules of `EnvironmentWorker`, the Python SDK class that syncs memory in the claude-quickstarts docker-memory demo.